Kenji is adding a "remove this conversation" button to an internal research assistant. His first draft is handwritten SQL that clears the main transcript rows, and he realizes that it would leave behind the related rows saved under the same session.

The assistant runs on the Claude Agent SDK for Python with `PostgresSessionStore`, the Postgres reference session store adapter. That adapter already implements `delete()`, and the deletion cascades to subpath rows, which are the rows for the same session whose `subpath` column differs from the main transcript's empty string. The method does not run automatically. It is called only when the application invokes `delete_session_via_store()` from the SDK. Kenji wires his button to `delete_session_via_store()` and discards the SQL. Sessions that nobody removes this way stay in the table, because the adapter never deletes rows on its own.